Lucía is reorganizing a documentation site with Claude Code, and she is tired of approving each edited page, new folder, and moved file. On other days she only wants Claude to study the site and propose an approach.

The setting `permissions.defaultMode` picks how new Claude Code sessions start, and three of its values cover her range. With `"default"`, or its alias `"manual"`, Claude Code runs file reads inside her working directories and some other actions without asking. With `"acceptEdits"`, it also runs file edits and common filesystem commands such as `mkdir` and `mv` without asking. With `"plan"`, Claude Code reads and plans.

For the reorganization she writes this in `settings.json`:

```json
{
  "permissions": {
    "defaultMode": "acceptEdits"
  }
}
```

When she wants proposals first, she changes the value to `"plan"`. Her `deny` rules keep blocking calls in all of these modes.